In Anthropic's Claude for Financial Advisors plugin, the portfolio-rebalance-review skill separates the drift target, meaning the allocation that holdings are measured against, from the models used for mapping. A model from the model-research platform is not automatically the drift target. When the household has its own IPS (investment policy statement), models feed only the Step 3 mapping. When Step 2 took its target from an assigned model or one the advisor selected, Step 3 scores the holdings against that same model and never a different one.